Because her county is a government customer of Microsoft, an IT manager assumes that any cloud dropdown should be set to an option with "Government" in its name. Her tenant is Microsoft 365 GCC, the standard Government Community Cloud, and she is connecting Claude to it.

For her tenant the correct choice is **Commercial**. The **Azure cloud** field on the **Microsoft 365** card of the Claude for Government Config page, which configures the Microsoft 365 connector for Claude Desktop, should be **Commercial** for most tenants, and that includes Microsoft 365 GCC, since GCC uses the commercial Microsoft Entra service. The other two values, **US Government GCC-High** and **US Government DoD**, are only for Microsoft tenants that are actually in one of those clouds. An administrator who is unsure can ask the person who registered the Entra application which cloud the tenant is in.